A coding assistant summarizes long debugging sessions while the programmer keeps working. Its author sends Claude's thinking blocks back with each request, and he considers parking a finished summary for several turns, to swap it in at a quieter moment.

With background compaction, the Claude Platform beta (header `compact-2026-09-04`, select models) that builds the summary alongside the running conversation, he shouldn't delay. Once the compaction block, the returned summary, has arrived, the very first request afterward should carry the swapped history: the block followed by the turns added since the compaction request was sent. The reason is the thinking generated while the summary was being written. Sending the swapped history immediately keeps that thinking valid.

In practice, the assistant looks for a finished summary before each turn's request and swaps first. On a model with preserved thinking, the conditions for kept thinking must also hold for those turns.